PCM audio at 32kHz and YUV420 video are the raw formats that a headless Zoom bot can receive when it captures meeting media itself, for example to feed an AI pipeline directly. The Zoom plugin's `meeting-sdk/linux` skill lists them under raw data access, one of the capabilities it attributes to the Zoom Meeting SDK for Linux.